`histchars=`, `HISTFILE=/dev/null`, and `INPUTRC` must be set on the polling process when workers from the hosted service start serving a self-hosted Claude Managed Agents server. The empty `histchars` stops `!` from referring to command history, `HISTFILE=/dev/null` means no history file is read or written, and the `INPUTRC` file turns off completion. The local experiment uses this file:

```bash
mkdir -p "$HOME/.config/cma"
cat > "$HOME/.config/cma/worker.inputrc" <<'EOF'
$include /etc/inputrc
set disable-completion on
EOF
```

Store it outside the worker's working directory, since the agent's file tools could rewrite it there.